**The customer's Linked billing link went through, but the token response never reached our server. Does it matter which scopes we asked for?**

It decides how you recover. The exchange with `auth.claude.com` returns the OAuth tokens only once, so a timed-out response leaves you without the connection ID and the tokens even though the connection exists. In the Linked billing beta (part of Claude Platform OAuth), the two cases are:

- **`billing:attribution` only:** Ask the customer to approve again with that same scope. The new exchange gives back the existing connection ID along with a new access token.
- **`billing:attribution` plus `offline_access`:** A repeat approval with those scopes returns `invalid_grant` and leaves the connection as it was. To get tokens, unlink the customer and have them link again.